Deciding when to stop reading a Claude Managed Agents event stream means telling a finished turn from a pause for a tool call. Both arrive as an idle event, so the stop reason has to be checked. This Python SDK loop runs over an open session stream:

```python
for event in stream:
    if event.type == "session.status_terminated":
        break
    if event.type == "session.status_idle" and event.stop_reason.type != "requires_action":
        break
```

It continues through a `requires_action` pause, leaves on any other `session.status_idle`, and exits unconditionally on `session.status_terminated`.